**`claude_code.subagent_completed` (Claude Code OpenTelemetry event)**

`claude_code.subagent_completed`, with `event.name` `"subagent_completed"`, is logged when a Claude Code subagent finishes and returns its result to the conversation that started it. The event suits rollups of tool use and run time by subagent type. It is the wrong basis for token or cost totals, because its `total_tokens` attribute covers only the subagent's final API request and not the whole run.